**The Access token field in a GitLab configuration**

Access token, reached through Edit > Access token on the organization's GitLab configuration, holds the token for GitLab-synced plugin marketplaces on Claude's Team and Enterprise plans. Errors that begin with "Authentication to … failed" or "Access denied" mean that this token is expired, revoked, or missing a required scope or role. The fix is to create a new token and paste it into the field.